**Self-test: fallback configuration in the Anthropic PHP SDK**

Each statement concerns refusal fallbacks on the Claude API, the mechanism that passes a refused request to another model. Decide whether it is true before reading the answer.

**1. "New Claude Fable 5.2 code should leave fallbacks out until refusals become a problem."**
False. Code newly written for `claude-fable-5-2` should include the server-side `fallbacks` parameter by default, on the beta messages call, with `claude-opus-4-8` as the fallback model and `server-side-fallback-2026-07-01` as the beta header.

**2. "If a provider has no server-side fallback support, PHP developers always write the retry themselves."**
False. The SDK retries `->beta->messages` calls once the client has the middleware. The exceptions are `MantleClient` and `Foundry\Client`, where the retry is hand-written.

```php
use Anthropic\Lib\Middleware\BetaFallbackState;
use Anthropic\Lib\Middleware\RefusalFallbackMiddleware;

// Passed as the client's requestOptions: argument
$clientOptions = ['middleware' => [new RefusalFallbackMiddleware([['model' => 'claude-opus-4-8']])]];

// Passed as requestOptions: on a conversation's requests
$state = new BetaFallbackState();
$callOptions = ['fallbackState' => $state];
```

**3. "The string `claude-opus-4-8` in that middleware works unchanged everywhere."**
False. It has to be written as the model ID of the provider in use.

**4. "One `BetaFallbackState` can serve the whole application."**
False. The rule is one per conversation, so two conversations get two objects, while the turns of a single conversation share one.

**5. "Both classes are imported from the same namespace."**
True. `RefusalFallbackMiddleware` and `BetaFallbackState` both live in `Anthropic\Lib\Middleware`.